**Adding saved credentials to requests in a self-hosted environment**

Sessions in a Claude Code self-hosted environment can have saved credentials added to their requests by a self-hosted Agent Proxy. The feature is a public beta that runs only on Linux, and Claude Code v2.1.352 or later is the version to use. Everything goes through `claude self-hosted-agent-proxy`: fetch the pinned proxy version with `download`, start the proxy with `run`, see whether it is ready with `status`, and check its health with `doctor`. A readiness check reads `claude self-hosted-agent-proxy status`.